Verifying Claude's output against something outside the conversation, struggling most when the subject lay beyond one's own expertise, and inventing new checking habits after a mistake slipped through: these three themes recurred when 129 Claude Academy participants described how they vet Claude's accuracy and relevance. Anthropic calls this area of AI fluency discernment. The three themes are the key insights of its Education Report on how people check Claude's work, which makes no prevalence claims beyond those participants.